Nobody on a construction coordinator's crew goes by their full name, her calendar isn't connected, and she is sure to forget some jargon during setup. She wonders whether any of this spoils the result. The notes of the `start` skill in Anthropic's productivity plugin address each point.

On names, they say: "Nicknames are critical — always capture how people are actually referred to". Claude is therefore to record what the crew really calls each person. On missing tools, the instruction is that if a source isn't available, Claude skips it and notes the gap, so setup continues without her calendar. On forgotten terms, the notes say that memory grows organically through natural conversation after bootstrap, the first-run workflow that builds memory from her task list. Terms she leaves out on the first day can come up later in ordinary conversation.